A Claude Console team that sees `analytics` under `client.beta.organization` might assume it is reserved for Claude Enterprise customers and skip it. Part of it is not. Usage figures and cost figures are served to both organization types, Console and Claude Enterprise, through `client.beta.organization.analytics.usage` and `client.beta.organization.analytics.cost`. These belong to the Usage and Cost Analytics API, a separate API from the Claude Enterprise Analytics API that happens to sit under the same `.analytics` name in the Anthropic SDKs.